**Returning MongoDB documents as JSON tool results to a Claude Managed Agent**

Documents read with `pymongo` can hold BSON values such as `ObjectId` and Python `datetime` objects, yet a custom tool on Claude Managed Agents sends its result back as JSON. The Claude Cookbook's fraud review example converts them first: a `datetime` turns into its `isoformat()` string, a `str`, `int`, `float`, `bool` or `None` is left unchanged, nested dicts, lists and tuples are processed item by item, and any other type, an `ObjectId` included, goes through `str()`. Handlers apply this to their return value:

```python
return _jsonable({k: v for k, v in doc.items() if k not in ("embedding", "_id")})
```

The helper doing the conversion is `_jsonable`.